Sandboxes for a translation agency's document agents are still running on Kubernetes, and the team needs them gone before swapping a restored backup into self-hosted Claude Managed Agents. The dispatcher manages sandboxes, so it is stopped first, and then the sandbox pods are deleted:

```bash
kubectl -n cma scale deployment cma-dispatcher --replicas=0
kubectl -n cma wait --for=delete pod -l anthropic.com/role=dispatcher \
  --field-selector=status.phase=Running --timeout=2m
kubectl -n cma delete pod -l anthropic.com/role=sandbox
```

The first line scales `cma-dispatcher` to zero replicas, the second waits up to two minutes for running dispatcher pods to be deleted, and the third removes the sandbox pods. Repeat all three per environment, putting that environment's namespace after `-n`. Skipping this shutdown means sessions created since the backup can lose their files before they are copied. The servers are stopped next.